**I've been saving `taskId` so I can pick a workflow back up later. Is that the right ID? And why do some of my runs seem to have fewer IDs than others?**

`taskId` only identifies the background task. The value for resuming is `runId`, which the `Workflow` tool returns in its `WorkflowOutput` in the TypeScript Agent SDK. Store it, then pass it as `resumeFromRunId` on a later `Workflow` invocation.

The runs that look short of an ID are probably ones with `status: "remote_launched"`, which were dispatched to a cloud session instead of running in-process. Those have no `runId`. For them, the cloud session URL in `sessionUrl` serves as the resume handle.

```typescript
// output is a WorkflowOutput
const handle =
  output.status === "remote_launched" ? output.sessionUrl : output.runId;
```